A configuration that names Opus 4.8 and asks for fast mode fails with an error, and swapping in Opus 4.7 gives the same result. Neither model has fast mode any longer, because it has been removed. The field to look at is `speed` in the Managed Agents (beta) `model` object: its value `"fast"` is what triggers the error on these two models. To keep fast mode in Managed Agents on the Claude API, use Claude Opus 5.5 or Claude Opus 5.